Eighteen Claude models can return an application-requested conversation summary. One is a Haiku model, `claude-haiku-5-5`. Four are Sonnet models: `claude-sonnet-4-6`, `claude-sonnet-5`, `claude-sonnet-5-5` and `claude-sonnet-5-6`. The six Opus models are `claude-opus-4-6`, `claude-opus-4-7`, `claude-opus-4-8`, `claude-opus-5`, `claude-opus-5-5` and `claude-opus-5-6`. Mythos contributes `claude-mythos-preview`, `claude-mythos-5`, `claude-mythos-5-1` and `claude-mythos-5-2`, and Fable contributes `claude-fable-5`, `claude-fable-5-1` and `claude-fable-5-2`. The feature that they all support is on-demand compaction, a Claude API beta enabled with `compact-2026-09-04`.